**Q: Honest confession: I've never opened Claude in my life. I own a small repair shop and I'm worried I'll be lost in the exercises. Is "AI Fluency for small businesses" going to assume I know my way around?**

Being new to Claude is fine. The Claude Academy course "AI Fluency for small businesses" speaks directly to people who haven't used Claude, Anthropic's AI assistant, and it provides clear guidance with each exercise to help them get started. The first lesson's exercise covers getting access to a language model, which takes 5–10 minutes and can be done by creating a free account at claude.ai.